A genealogy service has sessions whose threads have grown huge as agents work through years of parish records. Its operator is preparing to redeploy an older release of self-hosted Claude Managed Agents on Kubernetes and has pulled out the old server values file untouched.

One edit comes first. The old chart limits server memory to 4 GiB, and under that limit a session that has a thread larger than 512 MiB ends permanently. To avoid losing the long research sessions, the operator sets `server.resources.limits.memory` in the old server values file to the limit that the server runs with now. That limit is `6Gi` unless it was changed, and a changed limit is the value to copy instead.

The edited file is then the one passed to the server chart from the old archive's top directory:

```bash
helm upgrade cma-server kubernetes/server/chart --namespace cma-server -f cma-server-values.yaml --wait
```